**Extension points and the agentic loop in Claude Code**

Hooks, skills, and MCP are extension points of Claude Code. Like most of its extension points, they plug into specific phases of the agentic loop. That loop is the cycle Claude works through for every task: gather context, take action, verify results, and repeat until done. The statement covers most extension points, not necessarily every one.